**Made a worktree by hand with git at `../project-feature-a`. Now how do I point Claude Code at it, and how do I tidy up afterwards?**

Change into the directory and start Claude Code there. A git worktree is an ordinary working directory with its own files and branch, so a plain `claude` command is enough:

```bash
cd ../project-feature-a
claude
```

Git's own commands handle the housekeeping. To see which worktrees exist, list them:

```bash
git worktree list
```

When the work is finished, remove the worktree by its path:

```bash
git worktree remove ../project-feature-a
```

Creating and managing worktrees this way suits cases where you need a specific existing branch or a location outside the repository.